Java code that calls the Claude API compiles without any exception handling around the call, yet the call can still throw at run time. The reason is that the Anthropic Java SDK uses unchecked exceptions for failed requests. The helper below declares no `throws` clause, so a connection failure or an API error response simply travels up to its caller. Wherever the application chooses to handle such failures, a single type matches all of them: `AnthropicException`, which each of these exceptions subclasses.

```java
static Message ask(AnthropicClient client, MessageCreateParams params) {
    return client.messages().create(params);
}
```